**Q: I was browsing Anthropic's knowledge-work-plugins repo and saw a skill called signature-request. What does it do?**

It prepares a document for electronic signature and routes it to the people who must sign. The skill belongs to the Legal Productivity Plugin in the GitHub repository anthropics/knowledge-work-plugins, a plugin for in-house legal teams that is designed primarily for Cowork, Anthropic's agentic desktop application, and also works in Claude Code.

Its work comes in three parts: it runs a pre-signature checklist to verify that the document is complete, it configures the order in which the parties sign, and it sends the document for execution. Like the rest of the plugin, it assists with legal workflows but does not provide legal advice.